When a teammate fills in a Claude Code agent proxy provisioning link, the new credential does not start taking traffic. It is created together with a disabled rule and waits for an organization owner to enable it. Two activities in the Compliance API feed (GET `/v1/compliance/activities`) result from that one action. The credential's own creation is logged as `ccr_agent_proxy_credential_created`, and the step in the link's lifecycle, the teammate's submission, is logged as `ccr_agent_proxy_provisioning_link_submitted`.